**Acting on a quoted string, bracketed span or word in a Claude Code prompt**

To change what sits inside double quotes while in Claude Code's vim NORMAL mode, combine the change operator with the inner double-quote object: `ci"`. Deleting around a pair of parentheses is `da(`, and copying the inner word is `yiw`. These targets are called text objects, and the letter `i` means inner while `a` means around. Either letter can precede `w` (word), `W` (WORD delimited by whitespace), `"`, `'`, `(`, `[` or `{`, following an operator such as `d`, `c` or `y`.